**How do I confirm my migrated plugin really works?**

*I copied everything from `.claude/` into `my-plugin/`. What's the quickest way to check that Claude Code sees it all?*

Load the plugin for a single session, with no install, using the `--plugin-dir` flag:

```bash
claude --plugin-dir ./my-plugin
```

Then exercise each component under its new name, since plugin skills and agents take the plugin's name as a prefix:

* **Skills:** one you used to call as `/deploy` now runs as `/my-plugin:deploy`.
* **Subagents:** for an agent named `reviewer`, ask Claude to use `my-plugin:reviewer`.
* **Hooks:** trigger the event that each hook matches.

Use the prefixed names deliberately. Originals left under `.claude/` remain loaded, so a working `/deploy` tells you nothing about the plugin's copy.